"I didn't edit a single word of the prompt," insists the author of a bookkeeping assistant on the Claude Messages API. Yet whenever her code raises the request's effort level for a tricky reconciliation partway through a chat, the earlier conversation seems to be billed afresh.

Her text is unchanged, but the prompt that gets rendered may not be. On the Messages API, the top-level effort shapes the rendered prompt. Prompt caching reuses a stored prefix, so a mid-conversation change of top-level effort can invalidate all or part of that cache even when the messages are identical.

She has two options. She can hold the top-level effort steady for the whole conversation, or use the per-message form of effort, which keeps the cache on the models and `thinking` settings that accept it. Either way, `cache_read_input_tokens` in the responses shows whether cache reads continue.